**The "conflicting manifests" load failure in Claude Code**

```
Plugin <name> has conflicting manifests: both plugin.json and marketplace entry specify components
```

Claude Code shows this message when a marketplace plugin fails to load because it has its own `plugin.json` and its `marketplace.json` entry also declares a component field: `commands`, `agents`, `skills`, `hooks`, `outputStyles`, or `themes`. With every component field removed from the entry, the conflict is gone and `plugin.json` serves as the manifest, the same result the default `true` setting gives. The setting that makes the overlap a conflict is `strict: false` on the entry.